**How to lay out a first email to a business owner**

A former consultant who has just joined a private equity firm stares at a blank message to the owner of an industrial services company. He doesn't know what to say first or how to end it.

The `deal-sourcing` skill in the private-equity plugin of Anthropic's anthropics/financial-services repository gives Claude a four-part structure for a cold email, meaning a first message to a founder or CEO:

1. A brief intro of the sender and the firm. Claude asks the user for the firm intro if it isn't known.
2. Why this company caught the sender's attention, with something specific about product, market position or growth.
3. What the firm is looking for: partnership, not just a transaction.
4. A soft ask, such as "Would you be open to a brief conversation?"

All four parts have to fit within 4-6 sentences at most.